Step 6 of the `supplier-quote-request` skill in Anthropic's Claude for Manufacturing plugin tells suppliers when and how to answer a request for quote. It sets a response due date and a mandated bid structure. That structure calls for unit price at each quantity separately, tooling priced separately, tooling ownership, lead time split into first article and production, minimum order quantity, currency, validity period, and exclusions listed rather than implied.